While speeding up a grant-writing assistant, a freelancer searches for "Claude threads" and finds the word attached to two things. Her app makes plain Messages API calls and resends a long draft discussion every turn. Which one applies?

Message threads do. They are a beta feature of the Messages API: a request gets a `thread` parameter and the `message-threads-2026-08-12` beta header, the server keeps the conversation for a short time, and later turns send only new messages with the previous response `id`.

Session threads are the other result. They belong to Claude Managed Agents and are a different feature, despite the shared word. To tell whether an example is about message threads, she can look for `"thread": {"type": "create"}` or `"thread": {"type": "continue", "previous_message_id": "<previous id>"}` in a Messages API request.